Deduplicating an uploaded contact list in a Claude Managed Agents (beta) session yields a second file, not an edited original. The agent has to save its changed copy at a different path; in a cloud sandbox, a path under `/mnt/session/outputs/` also makes the copy downloadable through the Files API. The original cannot be overwritten because uploads attached as `file` resources have a read-only mount.